**Q: Before IT enrolled my laptop, I set up Claude Desktop myself with my Claude API account. Does my old setup still count?**

Not once a managed profile manages the configuration on that device. A managed profile is the configuration that an administrator delivers as an MDM profile, a registry policy, or the root-owned configuration file on Linux. Under such a profile, Claude Desktop ignores any configuration that an earlier Claude API account sign-in (the **Use your Claude API account** screen) saved.

A profile takes effect at the app's next launch. To check whether it manages your device, open **Developer > Configure Third-Party Inference…**. A read-only window means that the profile manages the configuration, and an editable window means that it doesn't.